Five npm packages extend the Anthropic TypeScript SDK to cloud platforms, and each one supplies its own client classes for calling Claude.

| Package | Client |
|---|---|
| `@anthropic-ai/vertex-sdk` | `AnthropicVertex` |
| `@anthropic-ai/bedrock-sdk` | `AnthropicBedrockMantle`, `AnthropicBedrock` |
| `@anthropic-ai/aws-sdk` | `AnthropicAws` (beta) |
| `@anthropic-ai/foundry-sdk` | `AnthropicFoundry` |
| `@anthropic-ai/google-cloud-sdk` | `AnthropicGoogleCloud` (beta) |

Installation follows one pattern, `npm install` followed by the package name:

```bash
npm install @anthropic-ai/vertex-sdk
```

The Bedrock package is the only one of the five that provides two clients. `AnthropicAws` and `AnthropicGoogleCloud` are the two that are in beta.